A bike-share operator's agent has several route-rebalancing scripts in progress when it reaches its spending limit. One custom tool call is waiting for the operator's server, and the on-call developer is about to reply to it.

The order of steps matters in a Claude Managed Agents session with async tools. To keep the scripts, raise or remove the `budget` (its amount is in cents) before any open call on their thread gets a result. For a call that waits on you, that means changing the budget first and answering second.

Otherwise work is lost: the server ends a script that makes another call after its first budget error, and it ends scripts that it had paused because the agent has a lot of unread output. A thread on which only MCP Tasks run is handled differently: the server cancels those tasks and ends their scripts.